**Certificates are off limits for now. Can I skip the tokens as well?**

*I'm the Owner. Our engineer says the unrecorded-CA exception applies to our Claude Enterprise MCP tunnel.*

Check the tokens anyway. That exception covers a certificate authority (CA) for which three things are true: a case for an additional CA applies (for example, an unfinished replacement or a return to the old CA), a running proxy might still serve it, and nobody has its fingerprint on record. When all three hold, you revoke no certificate on that tunnel, you contact your Anthropic account team, and you still go through each token. A token that no cluster or host uses and no Owner recognizes is unknown, so revoke it and respond to a compromised tunnel.